**Q: How does the privilege-log-review skill describe privilege for in-house lawyers in the US compared with the UK?**

Both recognize it in general, each with a contested boundary. The privilege-log-review skill, in the litigation-legal plugin of Anthropic's claude-for-legal repository, calls in-house counsel privilege jurisdiction-specific and contested. For the US, it says such communications are generally privileged when made to obtain or provide legal advice and the attorney is acting in a legal, not business, capacity; that distinction is fact-specific and contested. For the UK, it says the privilege is generally recognized, but the "dominant purpose" test applies and the line between legal and commercial advice is scrutinized. Claude is told to check the jurisdiction before classifying any in-house communication as privileged.